To find out whether an agent's graded work has passed in Claude Managed Agents, a client can poll `GET /v1/sessions/:id` and look at `outcome_evaluations[].result`, or follow the event stream. Three of the possible results end with an idle session: `satisfied`, `failed` (the rubric was fundamentally mismatched) and `max_iterations_reached`, which first allows a last acknowledgment turn that is not evaluated. A result of `needs_revision` begins another cycle, and `interrupted` completes the set of five. On the stream, the value appears in the `result` of the `span.outcome_evaluation_end` event.